Suppose a conversation with thinking has cached several turns and the next request passes something that is not a tool result. Claude Haiku 5.5 keeps the cached messages valid, as do Claude Opus 4.5 and later Opus models, Claude Sonnet 4.6 and later Sonnet models, and all Claude Fable and Claude Mythos models. Any model outside that list removes the earlier cached thinking from context and evicts the messages after it, though cached tools and system content survive. The dividing property in prompt caching is whether thinking blocks are preserved by default.